A logistics startup created its escalations channel last week, so it is nearly empty. Tomasz, the support manager, wants Claude to sort incoming problems, but nothing in the channel shows how his team ranks urgency or who handles what.

His triage instruction to Claude Tag needs to supply that. It should say that only a P1 mentions a person, and it should add the team's severity levels, owners and P1 contact whenever the channel's history does not already show them. Tomasz might send this once in the channel:

"Triage each new escalation here. P1 is tracking down for customers, P2 is a blocked customer, P3 is everything else. Tag the Carrier or Billing team as owner. Mention Aiko only for a P1."

With the ticketing tool connected and proactive replies on, Claude applies this to each new escalation without being tagged.